**Certificates on an MCP tunnel's page: where your own old CA is revoked**

**Certificates** is the list on a Claude Enterprise MCP tunnel's page in claude.ai, opened from **Organization settings > Tunnels**, where an Owner or Primary Owner revokes a certificate authority (CA). If you supplied a CA and its key and are replacing them, the entry to revoke is the one whose fingerprint matches the old fingerprint you recorded. Ask the Owner to act only after a test tool call through the tunnel passes. Revocation takes effect at once, so any install still on that CA starts failing requests.